**All public channels** is the default value of Claude Tag's **Channels Claude can search** setting, and most organizations can leave it in place. It lets workspace search in Slack cover public channels whether or not Claude has been added to them. The alternative, **Only channels Claude is in**, has a cost: Claude can't find messages in the other public channels, so its answers can miss context the team expects it to have.